An architect at an engineering consultancy is designing an agent that revises tender documents against a definition of done, draws on a large library of skills, and returns to the same project over several weeks. He needs the ceilings before he commits.

Three Claude Managed Agents limits shape his design, as listed in the `cma-primitives.md` inventory of Anthropic's `launch-your-agent` repository, refreshed on 2026-09-21. An outcome, the self-grading stop condition set with `user.define_outcome`, has a `max_iterations` of 3 by default and 20 at most. A session can have up to 500 skills.

Sandbox state is kept for 30 days, counted from sandbox creation, so a two-month tender outlasts it. For text that must carry across sessions, Managed Agents offers memory stores, which are collections of text documents that survive between sessions.